**`$.session.load` and the `session.load` event**

`$.session.load` lets a mod (plugin code extending Claude Code) resume, clear, branch or rewind the conversation between turns. Its companion, the `session.load` event, covers `/resume`, `/clear`, `/branch` and `/rewind`, and a mod can veto it. Both were added in Claude Code 2.1.333 on November 30, 2026. In that release, hooks on `*` or `session.*` began hearing the event as well.